# Troubleshooting: the verifier rejects a Claude ID token

Signing in with Claude (a Beta Service) returns an ID token, a signed JWT that the app must validate before it uses any claim. When validation fails, the failing check usually points to the cause.

**Expired or not yet valid.** An ID token expires 10 minutes after issue. `iat` is the issue time, `exp` is the expiry time, and `nbf` is the time before which the token isn't valid. A token stored at login and validated again an hour later has expired.

**Issuer mismatch.** The expected `iss` is `https://identity.anthropic.com/users`. A verifier configured with the `auth.claude.com` host of the token endpoint is comparing against the wrong value.

**Audience mismatch.** `aud` holds the app's client ID. Confirm that the verifier has the client ID of the app that made the request.

**No `nonce`.** The claim echoes the `nonce` from the authorization request and is absent if the app sent none. ID tokens from a refresh don't have it either, so don't check it on them.

**Algorithm not allowed.** ID tokens use ES256 unless the app was switched to RS256 in the Claude Console. After a switch takes effect, refreshes return ID tokens with the new algorithm, even for people who signed in earlier. The fix is to match the app's setting. The discovery document lists both algorithms, but an app accepts only its own, except during a switch.

**Signature fails.** The verifier may have taken the wrong key. The set at `jwks_uri` mixes P-256 elliptic curve keys for ES256 with RSA keys for RS256. Every key has a `kid` and an `alg`, and the token's header names the `kid` and `alg` of its signing key. Select the key by those two values.